A web developer is moving an existing page into the browser window that Zoom shows inside its client, and she wonders whether her usual session cookie settings will carry over. The quick start in the Zoom plugin, a partner-built Claude plugin in anthropics/knowledge-work-plugins, says that SameSite=None is required for the Zoom embedded browser. Its Hello World Zoom App configures the cookie-session middleware this way:

```javascript
app.use(cookieSession({
  name: 'session',
  keys: [process.env.SESSION_SECRET],
  maxAge: 24 * 60 * 60 * 1000,
  sameSite: 'none',
  secure: true
}));
```

She should set `sameSite: 'none'`, which the example pairs with `secure: true`. The `maxAge` expression works out to 24 hours. The session matters in this app because it carries the OAuth state and code verifier from `/install` to `/auth`, and afterward it stores the tokens.